**Decision guide: is your MCP tool ephemeral or persistent?**

The Model Context Protocol (MCP) proposal SEP-2322, Multi Round-Trip Requests (created 2026-02-03), begins by sorting tools into two types according to whether the server accumulates state. Three questions place a tool in one group or the other.

1. **When the tool needs more information from the client, can it start from scratch once that information arrives?** If so, and nothing accumulates on the server side, the tool is *ephemeral*. A weather app and a tool for accessing email are the proposal's examples.
2. **Does the server generate a large amount of state before it asks, and pick that state up afterward to continue?** That describes a *persistent* tool.
3. **Does the server keep processing in the background while it waits for the client?** Tracking that ongoing work takes server-side state, so this tool is *persistent* as well.

Accessing an agent is one persistent example. Another is spinning up a VM and then needing user interaction to manipulate it.

**Why the classification matters.** SEP-2322 states that the vast majority of MCP tools will be ephemeral, and that deploying tools in a horizontally scaled, load-balanced service is extremely common. That combination is the case it optimizes for. An ephemeral tool spread over many instances has no state of its own to preserve, and the proposal lets a server ask the client for more input during a request without shared storage across instances or stateful load balancing. The stated aim is a significant reduction in the cost of operating MCP servers at scale, and the claim is made for the common case.

The SEP records the design as accepted; the current MCP specification and its changelog hold the authoritative requirements for either type of tool.